The ClinicalTrials.gov connector gives Claude access to the NIH/NLM registry of more than 500,000 clinical studies. An individual Claude user sets it up in three steps:

1. Navigate to Settings > Connectors.
2. Find "ClinicalTrials.gov".
3. Click "Connect".

These steps differ from the organization Owner's route on Team and Enterprise plans, which runs through Admin settings > Connectors.